**Q: My plan is to start our Claude Enterprise admin key with one scope and add more as the integration grows. Any problem?**

Yes. An Enterprise Admin API key, the credential for managing a Claude Enterprise organization, can't gain scopes after it has been created. Scopes are the permissions that determine what the key reaches, so write down every scope your program needs before you click **Create key** in claude.ai.

If you later find one missing, replace the key. Create a new key with the complete set of scopes, switch your program over and confirm that its calls succeed, then delete the old key on the API settings page (**API** under **Organization settings**).